A small studio ships two products on the Claude API. Its home-renovation planner has users who return to a single chat for months, and support currently tells them to start a new one when it fills up. Its code-migration agent makes tool call after tool call and sometimes runs out of room before finishing.

Both are ideal cases for threshold compaction, a beta feature in which the API automatically summarizes older context once a token threshold is reached. The planner is a chat-based, multi-turn conversation where users stay in one chat for a long time. The migration agent is a task-oriented prompt needing a lot of follow-up work, often tool use, that might exceed the context window.

For either product, the studio sends the beta header `compact-2026-01-12` and adds `{"type": "compact_20260112"}` to `context_management.edits` in its Messages API requests.